A craft brewery's developer wrote a procedure that has Claude assemble weekly batch reports. The right procedure fires every time, yet the head brewer complains. Some weeks the step that validates fermentation readings is skipped. Other weeks every step runs, but the report lacks a column and its tables are misaligned.

The procedure is packaged as an Agent Skill, a folder of instructions centered on `SKILL.md`. Two separate evaluation dimensions describe the complaints. Instruction following measures whether Claude adheres accurately to what the Skill says; skipped validation steps and use of the wrong libraries are failures of this kind. Output quality measures whether the Skill yields correct, useful results; reports with formatting errors or missing data fail here.

The developer should make each an approval gate before deployment, checking both what Claude did along the way and the finished report.